**My postdoc project has stalled halfway through. I assumed the Scientific Problem Selection skill was only for brainstorming brand-new ideas, so it's no use to me now, is it?**

That assumption is too narrow. Scientific Problem Selection, a skill in Anthropic's Life Sciences Marketplace for Claude Code (anthropics/life-sciences), is meant to help with troubleshooting stuck projects as well as with project ideation, risk assessment and strategic scientific planning. Its README lists four use cases: pitching and refining new research ideas, evaluating project risks and feasibility, navigating decision trees in active projects, and strategic research planning and problem choice. A stalled project falls under the troubleshooting and decision-tree uses. The plugin ID is `scientific-problem-selection@life-sciences`.